Whether a cell should display as currency, a plain count or a percentage is decided from four pieces of context read together: tab name, table title, column header and row label. If doubt remains, the original source document should be examined, and the fallback is cleaner formatting ("less is more"). These instructions to Claude make up the format detection step in the normalization phase of the datapack-builder skill, part of the investment-banking plugin in anthropics/financial-services.